A revenue operations analyst is skeptical by habit. Before she lets account teams rely on an assistant's answers about their customers, she asks a simple question: where does the information come from?

For the Common Room connector for Claude, the vendor gives its answer in the Claude marketplace listing. Common Room claims that "Every result is grounded in real context, real prioritization, and real revenue opportunity directly from your CRM fields, scores, enrichment, and signals - so you always know what's actually happening in your accounts." CRM refers to the customer relationship management system. The claim names four inputs: the user's CRM fields, scores, enrichment and signals. Its stated purpose is that users know what is actually happening in their accounts. She can note those four inputs as the origin of results, while recording that the statement is Common Room's own description of its product.